**Q: I've just become the admin for Claude Code at my company. What's the usual way to lock down plugins without shutting them off entirely?**

The common lockdown allows two marketplaces (plugin catalogs): the official marketplace and your organization's own. You express that with the `strictKnownMarketplaces` allowlist in managed settings, the policy that every machine in your organization reads.

Don't stop there, because the allowlist doesn't block the `--plugin-dir` flag. Pair it with the `disableSideloadFlags` managed setting so that users can't load plugins from a local directory or a URL either. That setting rejects flags such as `--plugin-dir` and `--plugin-url` at startup. With both in place, the allowlist governs marketplace sources and `disableSideloadFlags` covers plugins loaded from outside a marketplace.